Sourcegraph's competitor sentiment dashboard is a tool that the code intelligence company created using Claude. It tracks user sentiment and compares it across competitors. Anthropic's Claude Enterprise case study lists the dashboard as one of two key workflows that incorporated Claude, next to weekly community feedback reports, and credits Claude with simplifying competitor sentiment analysis for the company.